**Creating a Cobrowse agent or customer token in JavaScript**

Issuing a token for a Zoom Cobrowse session involves two credentials with different jobs: the SDK Key fills the payload's `app_key` claim, and the SDK Secret signs the JWT. Customers and agents share one set of claims, with `role_type: 1` marking a customer and `role_type: 2` marking an agent. The Zoom plugin in Anthropic's knowledge-work-plugins repository shows the agent case, which ends in a `jwt.sign` call that uses HS256.

```javascript
const agentPayload = {
  user_id: "agent_456",
  app_key: "YOUR_SDK_KEY",
  role_type: 2,
  user_name: "Support Agent",
  iat: Math.floor(Date.now() / 1000),
  exp: Math.floor(Date.now() / 1000) + 3600
};

const token = jwt.sign(agentPayload, SDK_SECRET, { algorithm: 'HS256' });
```